**Q: Does "cleared" mean the Claude API deletes a `clear_at` system message, or am I supposed to strip it out to avoid paying for it?**

Neither happens. A turn-scoped system message (`clear_at: "next_user_message"`, in beta under the header `mid-conversation-system-clear-at-2026-08-21`) stays in your `messages` array after it's cleared. Clearing has two effects: the model stops seeing the message, and the message costs no input tokens.

Stripping old copies therefore saves you no input tokens. If you repeat a reminder across a Claude Fable 5.1 tool loop, keep each earlier copy in its position with its text untouched, and add the new one after the latest user message. Removing or rewriting the old ones edits earlier turns and invalidates the thinking blocks that followed them.